**I'm new to these events, so forgive the basic question. For Code with Claude 2026, my understanding is that in-person seats were handed out by a lottery. Did I get that right?**

Yes, Anthropic said attendees would be selected by random drawing. In-person space at Code with Claude 2026, Anthropic's developer conference, was limited across all three host cities: San Francisco, London and Tokyo. Anyone who wanted a seat had to apply, and applications opened on March 18, 2026, the day of the announcement. Anthropic stated that applicants would be notified in early April, before the first event in San Francisco on May 6, 2026.